An IT administrator supporting the legal department has just hooked up the team's chat tool. The lawyers want their assistant to notice it, but nobody wants to answer the setup questions again. Anthropic's privacy-legal plugin, from the claude-for-legal repository, handles this with one argument to its setup skill:

```
/privacy-legal:cold-start-interview --check-integrations
```

This re-runs the availability check for document storage, Slack and scheduled-tasks, then updates the `## Available integrations` section of the practice profile at `~/.claude/plugins/config/claude-for-legal/privacy-legal/CLAUDE.md`. It does not re-interview the user. The option is meant for the moment when someone connects or disconnects an MCP (Model Context Protocol) connector, which links Claude to an outside tool, and wants the plugin to register the change without rerunning the full setup.